**Q: What files do I actually end up with after running month-end-prep?**

A: You get two files, which together make up the close packet. The `month-end-prep` skill in Anthropic's Small Business plugin exports them in Step 8, after the owner has given explicit sign-off at Step 6. One is a workbook named `close-packet-[YYYY-MM].xlsx`, and the other is a one-page summary named `close-packet-[YYYY-MM]-summary.pdf`. The `[YYYY-MM]` placeholder stands for the year and month. The skill tells Claude to save both files to the Desktop, or to another path if you specify one, and then to confirm the file locations with you.